**Q: Is it right that Praxis AI compared several models before picking Claude for its virtual teaching assistants?**

Yes. CEO David James Clarke IV described the comparison in Anthropic's case study on Praxis AI: "When we tested different models, Claude stood out for its ability to maintain context and provide nuanced, educational responses." That is Clarke's assessment of Praxis's own testing, and the model that Praxis made its default was Claude 3.5 Sonnet. The case study names a second consideration as well. The ability to anonymize student information while still delivering personalized support was crucial for maintaining academic integrity.